**`Button` with `children` in the Desktop app and VS Code**

A `Button` is one of the elements that a Claude Code mod, a plugin with a hooks module, can return from a `ui.render` hook. When the `Button` has a `children` prop, two apps show different text for it. The Desktop app draws the children. The VS Code extension draws the button's `label` prop instead, in place of the children. An unset `label` defaults to the text inside the children. Children other than a single string need Claude Code v2.1.295 or later.